**Research-only agent, five known sites: which network mode?**

*My Claude Managed Agents agent uses nothing except `web_search` and `web_fetch`. C# SDK.*

Choose `limited`. Since you can name the sites, `unrestricted` networking is unnecessary. In a Managed Agents (beta) cloud environment with `limited` networking, the host list applies to the `web_search` and `web_fetch` tools too, so put your five sites in it. The field is `allowed_hosts` in the API, `AllowedHosts` in C# and Go, and `allowedHosts` in Java and PHP. Entries are bare hostnames or wildcard patterns such as `*.example.com`.

Be aware of one side effect: the list is not specific to those tools. Any host you add for them is also open to code running in the sandbox.